A company sells a customer-support chatbot that each client hosts on its own preferred cloud. Long support threads need their older turns summarized automatically, and the lead developer wants to know whether a Claude Platform feature covers every deployment or whether she must build her own.

Threshold compaction has the API summarize older context once a token threshold is reached. It is in beta and uses the beta header `compact-2026-01-12`. It is available in beta on these platforms:

- Claude API
- Amazon Bedrock, including bedrock-runtime
- Claude Platform on AWS
- Claude Models on Google Cloud, both Anthropic managed and Google managed
- Microsoft Foundry

A client on any of these can use the feature, and its status is beta on each. With the Python SDK's `anthropic.Anthropic()` client, the header goes in as `betas=["compact-2026-01-12"]` on `client.beta.messages.create`.